**Q: Tool use for a Claude customer service agent. Step one?**

A: Write a list. Before defining anything in code, note every external tool or API that the prompt should use to take actions or fetch information at conversation time.

The list can be very short. Anthropic's customer support agent guide, which builds a car insurance chatbot with the Python SDK, begins with exactly one entry: a tool named `get_quote` that calculates an insurance quote. With that settled, the guide adds three things to `config.py`: the model name (`claude-opus-5-6`), the tool definition, and a stub implementation of the function. This is client-side tool use, meaning that Claude signals which tool to use and with which arguments, while your application performs the actual calculation.